A product designer on a recipe app hears two complaints: the screen stays empty too long, and the actual answer starts late. The team's dashboard has a single "response time" column that cannot separate them.

For a streamed Claude API reply, the Claude Cookbook on latency optimization reports three times. "First thing on screen" is the first thinking or answer text to arrive. "First answer text" is when the answer itself begins. "Done" is the end of the reply, or time to last token (TTLT). If no answer text came, the end-of-reply time stands in as the first-answer time. In the Python below, `marks` holds seconds since the request was sent under the keys `"thinking"`, `"text"` and `"done"`; the first two are left out when no such text arrived.

```python
times = {
    "first thing on screen, s": min(marks.values()),
    "first answer text, s": marks.get("text", marks["done"]),
    "done, s": marks["done"],  # TTLT
}
```